**Q: Our logs record the time from a response finishing to the next request going out. Good enough for choosing a Claude cache TTL?**

That interval is too short. The TTL is how long a Claude API prompt cache entry lasts, and generation time counts against it. Measure from the start of one request to the start of the next, so that a long generation is included in the gap.

Then look at the distribution of those gaps, not their average. Suppose half your gaps last one minute and half last ninety. The average, about 45 minutes, suggests the 1-hour duration, yet no actual gap is near it, and on gaps longer than an hour that duration (written at 2x instead of 1.25x) costs more than the default.